Avoiding `` `tool_result` blocks must come before other content `` while still sending a user's text or image alongside a late result comes down to placement: the user's content goes after the `tool_result` blocks. A late result, in the async tools of the Claude Messages API, follows the same call's running result. Giving the text or image a `user` message of its own just before the result is no workaround. The API merges consecutive `user` messages, so the request fails with the same 400 error.